Hannah, a solo founder, knows what feature she wants next but has nobody to question her idea. Her planning notes are three bullet points, and she tends to discover the awkward cases halfway through building.

Claude Code can be told to ask the questions. The Claude Code prompt library calls this drafting a spec by interview, where a spec is a written description of what to build. Its example prompt is:

```text
I want to build per-workspace rate limits. interview me about implementation, UX, edge cases, and tradeoffs until we have covered everything, then write the spec to SPEC.md
```

The prompt names the feature and lists four topics for the interview: implementation, UX, edge cases and tradeoffs. It sets the stopping point at having covered everything, and it names the output file, `SPEC.md`. Hannah replaces "per-workspace rate limits" with her own feature, sends the prompt, and answers Claude's questions.